**`--worktree` sessions, resumed sessions and permission rules**

`--worktree` sessions in Claude Code were changed in version 2.1.361 (January 6, 2027) to keep the `permissions.deny` rules and most `permissions.ask` rules of a `.claude/settings.json` that is git-ignored or untracked. Most ask rules carry over, not all of them. The same release changed resumed sessions to keep the deny and ask permission rules that had been set for that session alone.